Every call to the Claude API runs under some API version, and Java developers using Anthropic's SDK get that version from the library itself. The value is whichever API version was current when the installed SDK's major version came out. An engineer planning to pick up a later API version should look at the first number in the `anthropic-java` version in the Gradle or Maven build, because the path forward is an upgrade to a new major version of the Anthropic Java SDK.